# Briefing: explaining a sudden spike or drop with metrics-review

Investigating a sudden spike or drop is one of the stated uses of the metrics-review skill in Anthropic's Product Management plugin. The others are running a weekly, monthly or quarterly review, comparing performance against targets, and turning raw numbers into a scorecard with recommended actions.

**Context comes first.** While gathering data, the skill tells Claude to ask the user whether any known event, such as a launch, an outage, a marketing campaign or seasonality, might explain the changes. Claude also asks for the time period to review, the metrics to focus on (or whether to take the full product metrics suite), and any targets or goals for comparison.

**Each key metric gets five checks.** These are its value today; whether it is up, down or flat against the previous period, and over what timeframe; how it compares with its target; whether the trend is accelerating or decelerating; and whether it shows anomalies, meaning sudden changes, spikes or drops.

**Metrics are then read together.** The skill has Claude ask whether changes in one metric correlate with changes in another, whether leading indicators predict changes in lagging metrics, and whether segment breakdowns show that one specific cohort is driving an aggregate trend.

**The findings are written into Trend Analysis.** This part of the review covers each metric worth discussing. It describes the change and its significance, offers the likely cause on the basis of known events, correlated metrics and segment analysis, and judges whether the movement happened once or is sustained.